**`thinking: {"type": "disabled"}` on always-on models**

The `disabled` thinking type asks the Claude API to turn thinking off. A Claude model with thinking always on refuses it and returns a 400 `invalid_request_error`:

```text
"thinking.type.disabled" is not supported for this model. Use "thinking.type.adaptive" and to minimize thinking, set "output_config.effort" to "low".
```

Remove the `thinking` field from the request, and the model uses adaptive thinking. In the C# and Go SDKs, the field to leave out is spelled `Thinking`.